The `thinking` field controls, in a Claude `messages/create` request, whether Claude thinks in thinking blocks. It takes a `type` such as `"adaptive"` or `"disabled"`. Claude Managed Agents doesn't expose this field: an agent has no `thinking` field at all. Managed Agents sets the thinking configuration itself, so a developer who defines an agent has no thinking `type` to choose there.